**Keeping lists of stocks to follow**

Kwame, a nursing student with a Questrade brokerage account, jots down companies he wants to follow on the back pages of a notebook. He asks a friend whether Claude could work with such lists in his account, including changing them later.

The Questrade MCP server, listed in the Claude marketplace as the Questrade plugin, includes three watchlist tools. Tools are the named operations the server offers Claude. For watchlists they are `create_watchlist`, `edit_watchlist` and `get_watchlist`, which match his wish to make, change and retrieve a list.

Two other families appear in the same listing. The custom index tools follow the same pattern: `create_custom_index`, `edit_custom_index` and `get_custom_index`. The flow tools are `create_flow`, `get_flow` and `get_flow_history`. Kwame connects the plugin through the "Add to Claude" button on its marketplace page.